**Avoiding temp-file collisions between parallel Claude Code sessions**

Several background sessions dispatched from Claude Code agent view (research preview) can run shell commands at the same time, and each needs somewhere to put temporary files that the others won't overwrite. Each session has its own directory, `~/.claude/jobs/<id>`, with a `tmp` folder inside that lasts until the session is deleted. A shell command finds that directory through an environment variable set for the session, `CLAUDE_JOB_DIR`, so the path to write to is `$CLAUDE_JOB_DIR/tmp`.